The preview model `claude-mythos-preview` has Deprecated status on Anthropic-operated platforms such as the Claude API. Anthropic deprecated it on June 9, 2026, and lists the retirement date as "To be announced." Deprecated means that the model is still functional but no longer recommended, and Anthropic warns that models in this state are likely to be less reliable than active, fully supported ones.